**Q: I've run advisory compliance for years. Is it correct that Anthropic's design checks trades before they happen and builds compliance into the agent itself?**

That matches the description. Anthropic's financial services guide to building autonomous AI agents says compliance and regulatory adherence is embedded directly into advisory agents. In its design, Bedrock's private endpoints deploy Claude agents that are fine-tuned on specific compliance policies.

The checking step is called pre-trade compliance. It validates proposed trades against three things: mandates, restrictions and risk limits. At the same time it automatically generates the required documentation, and the guide names MiFID II reports as one of the documents included.